**I use Cursor at work and Claude Code at home. My understanding is that with Supersql both of them get read-only access to my SQLite and Postgres databases through something running locally. Is that correct?**

Yes, that matches the Supersql plugin's listing in the Claude marketplace. Its `supersql-agents` skill covers agents working on a person's own Postgres and SQLite databases through the Supersql app on a Mac. Three agents are named: Claude Code, Claude Desktop and Cursor. They connect through the app's local MCP server, and the access is described as read only. The condition is the Mac app itself, since the listing says that Claude cannot reach your own databases without it.